Gabriela, a QA engineer, keeps a log of every spreadsheet that Claude generates during test runs. She currently opens a file browser and copies each name, size and creation time by hand.

A helper in the Claude Cookbook tutorial "Introduction to Claude Skills" (October 14, 2025) supplies those details in Python for files made by beta Claude Skills such as `xlsx`. The function `get_file_info(client, file_id)` lives in `file_utils`, the cookbook's own local module, and returns metadata under the keys `filename`, `size` and `created_at`.

```python
from file_utils import extract_file_ids, get_file_info

for file_id in extract_file_ids(excel_response):
    info = get_file_info(client, file_id)
    if info:
        print(f" Filename: {info['filename']}")
        print(f" Size: {info['size'] / 1024:.1f} KB")
        print(f" Created: {info['created_at']}")
```

`excel_response` is the reply from `client.beta.messages.create`. Dividing `size` by 1024 displays kilobytes. Gabriela keeps the `if info:` guard, which the tutorial runs before reading any key.